# Code review: advisor placement and defaults in a Claude Managed Agents config

A pull request in Python creates a Claude Managed Agents (beta) support agent that answers one question at a time. For each question it hands the reading to copies of itself, and it should be able to consult an advisor model mid-turn. The submitted block, with `advisor_model` holding the chosen model and `roster` holding the list of agent entries:

```python
multiagent={
    "type": "multiagent_20261001",
    "subagents": {"type": "enabled",
                  "predefined_agents": [*roster, {"type": "advisor"}]},
}
```

**Comment 1: move the advisor.** On the `multiagent_20261001` type, the advisor exists only as the block's `advisor` member. A `{"type": "advisor"}` entry never belongs in `subagents.predefined_agents`. The correct form is `advisor: {"type": "enabled", "model": ...}`.

**Comment 2: omitted members are not all off.** At creation, anything left out takes its default, which is enabled for `workflows` and `subagents` and disabled for `advisor`. As written, this agent would be able to start workflow runs, the background executions of programs that run many agents in phases.

**Comment 3: workflows do not suit this agent.** A one-question-at-a-time agent that delegates reading to its own copies fits a roster with workflows disabled. With no fan-out at all it would need neither, and a team of specialists would keep workflows on.

**Comment 4: the roster shape is right.** The `predefined_agents` list under `subagents` is optional and may hold as many as 20 agents.

The revised block:

```python
multiagent={
    "type": "multiagent_20261001",
    "subagents": {"type": "enabled", "predefined_agents": roster},
    "workflows": {"type": "disabled"},
    "advisor": {"type": "enabled", "model": advisor_model},
}
```

This configuration is not for Amazon Bedrock, which accepts only the `coordinator` type and offers no advisor models.